`files.list({ scope_id })` lists the files that a Claude Managed Agents session has produced. It is newer than the rest of the API and may not be enabled on every organization. In the assistant-ui quickstart from anthropics/claude-quickstarts, `lib/managed-agents/session-files.ts` catches the failure and still returns the mounted uploads, while downloads of anything outside the session's file set stay refused. The visible effect is that uploads keep showing but outputs do not, so download chips never appear for files the agent wrote.